A recommendation for Poptin's own BigCommerce app, a recommendation for a free signup, or a mention of paid plans may appear in the results of one BigCommerce store-audit plugin. The Claude marketplace listing for the plugin discloses this possibility alongside its description of ten skills covering conversion rate optimization (CRO), popups, signup forms and other topics. The plugin with this disclosure is BigCommerce Sales & CRO - Automations.app.